**Q: I'm logged in to everything in my regular browser, but Claude Desktop's Browser pane treats me like a stranger. Am I missing a setting, or should I be using something else?**

The Browser pane in the Code tab runs on its own browser profile, kept apart from your personal browser, so you appear logged out there. It's the right choice for building and testing your app and for sites where your identity isn't needed. You can still sign in to sites inside the pane.

For tasks where Claude should act as you in sessions you're already logged in to, use the Claude in Chrome extension. It shares your browser's login state.